**Three requests about a Slack channel, three Claude Tag actions**

"Claude shouldn't take part here" calls for changing the channel's settings to turn Claude off, not for deleting anything. "Clear the settings, but keep the sessions and memory" describes a channel reset. "The project ended and we're retiring this channel" or "we have no more use for its sessions and memory" is the case for removing the channel from Claude Tag. For API access, the organization must be on Claude Enterprise, and the Claude Tag API is a beta.